"Organize files in Google Drive" is a Claude Academy use case built around Claude in Chrome. Its subject is putting files stored in Google Drive in order with Claude in Chrome. Claude Academy tags it Personal, lists it at 15 minutes, and shows it under "More ways to use Claude" on academy.claude.com/use-cases.